`office_agent.token.usage` is a Claude for M365 counter that also appears as a span event on each `agent.stream` span whose model call completes. It is emitted once for each token type with a nonzero count, carrying `token_usage.type` (`input`, `output`, `cacheRead` or `cacheCreation`), `token_usage.model` and `token_usage.token_count`. An OpenTelemetry collector that receives only some content categories gets the event without its attributes. The span itself holds the same counts as `input_tokens`, `output_tokens`, `cache_read_tokens` and `cache_creation_tokens`.